**Review checklist: confirmations in the CAD work of Claude for Manufacturing**

The CAD adapter of the Claude for Manufacturing plugin, `cad-adapter.md`, attaches checks to the Fusion work in step 7 of `rfq-to-quote`. A reviewer can look for each of them.

**A model adapted from a prior part (path B)**
- The user opened the prior model, since a scripted open from the hub is not verified.
- Its name, document reference, version number and unsaved changes were read without writing.
- Its version was read once more after the run. A version that moved stops the run.

**A customer's STEP file (path C1, unverified)**
- Every hole and pocket was treated as a reading to confirm at the checkpoint called Gate 3. These features are recognised from faces because STEP carries bodies without a feature history.
- Every tolerance traces to a drawing or the customer's text, or appears on the `unreadables` list. None was read from the STEP file.

**A model built from a drawing (path C2)**
- Each sketch dimension carries its drawing view and zone.
- Filleted edges were read back to show that the correct ones took the radius.
- Any "break all edges" note became a chamfer set that cites the note.
- Bodies, bounding box and volume were compared with a hand calculation from the drawing.

**Verification labels**
- Only prismatic features built from a drawing count as verified.
- Threads, lofts, sheet metal and other features, where they were built, are declared as not verified.
- Path A uses the same calls with dimensions read from text, and it has not been run.